A team that already splits Claude Platform usage by project tag can split cost the same way, with no second set of parameters to learn. Grouping and filtering by project and by project tag are available for both kinds of report, so `group_by[]=tags.claude_project[cost_code]` or `claude_project_ids[]=claude_proj_...` can be sent to either one. The two endpoints are the usage endpoint and the cost endpoint of the Usage and Cost Analytics API, and the capability is a beta identified by the header `analytics-usage-cost-2026-08-24`.